**Compaction: what it does**

Compaction is a context-management technique, available server-side on the Claude API under a beta header, for conversations that are approaching the context window limit. It summarizes what the conversation contains and then reinitiates from that summary. The goal is a high-fidelity distillation, so that the agent can keep working with minimal performance degradation. Architectural decisions, unresolved questions and key facts are carried into the summary, and redundant content is discarded.